Omar, a tenant administrator at a municipal court, is linking Claude to a vendor's docket search product. He has the address, but the setup form asks how Claude should talk to the server and offers two options. He is tempted to pick one at random.

The field is **Transport**, part of adding a connector in Claude for Government. A connector links Claude to an external service's Model Context Protocol (MCP) server, which publishes tools that Claude can call. **Transport** selects how Claude talks to that server, and the choices are HTTP and SSE. The right one is whichever the server supports, so the answer comes from the server and not from Omar's preference. He asks the vendor which of the two its MCP server supports, then returns to **Settings > Config**, opens the **Connectors** card, clicks **Add connector** and selects the matching option.